Containers aren't used at Ahmed's manufacturing firm; services run directly on Linux VMs under systemd. He wants to start two Claude Code runners on one VM and bound the memory of each. The runners belong to a self-hosted environment, which runs Claude Code cloud sessions in his network (public beta on Team and Enterprise plans).

The memory bound is `MemoryMax` on the runner's unit, set to one session's memory with the runner at `--capacity 1`. The two-runner plan has to change, though: without containers, run one runner per host. Runners that use the same `--base-dir` on one filesystem share the repositories cloned there. At `--capacity 1` with no `checkout` lifecycle hook, for example, their sessions on one repository can work in the same checkout at the same time.

Ahmed can use one VM per runner, or give each runner a container on the shared host.